**What is this `page_MjAyNS0w...` string in a Claude Code Analytics API response? Should I decode it?**

Leave it as it is. It is an opaque cursor, a token that you only hand back, and it gives the Claude Code Analytics API stable pagination over large results. Start with `starting_at` and `limit`, then repeat the same `starting_at` and put the cursor from the response's `next_page` field into `page`:

```bash
# First request
curl "https://api.anthropic.com/v1/organizations/usage_report/claude_code?starting_at=2025-09-08&limit=20" \
  -H "anthropic-version: 2026-10-21" \
  -H "x-api-key: $ANTHROPIC_ADMIN_KEY"

# Next request
curl "https://api.anthropic.com/v1/organizations/usage_report/claude_code?starting_at=2025-09-08&page=page_MjAyNS0wNS0xNFQwMDowMDowMFo=" \
  -H "anthropic-version: 2026-10-21" \
  -H "x-api-key: $ANTHROPIC_ADMIN_KEY"
```

The cursor shown is an example, so use the one that your own response returns. `ANTHROPIC_ADMIN_KEY` holds your Admin API key.